A support engineer wrote three long paragraphs into the summary at the top of his instructions for Claude, reasoning that more detail there would help them get picked up. A reviewer told him to cut it down, and he wants actual numbers.

His package is a custom skill, and the summary is the frontmatter, the metadata at the top of the skill's SKILL.md file. Keeping frontmatter minimal makes skill discovery faster. The Claude Cookbook gives two sizes: 64 characters for `name` and 1024 characters for `description`.

A plain Python check catches overruns before upload:

```python
name = "ticket-triage"
description = "Sorts support tickets by product area and urgency."
assert len(name) <= 64
assert len(description) <= 1024
```

The detail he removes from the description can move into the rest of SKILL.md.